**`verbatim_prompts` (Claude Agent SDK for Python)**

`verbatim_prompts` is a `bool` on `ClaudeAgentOptions`, default `False`, that delivers every prompt as written. The SDK does this by sending each user message with its `client_composed` field set to `True`. The option is intended for prompt text containing content the end user didn't type. While it's on, any `client_composed` value you set gets overwritten, so per-turn control means leaving it off and putting `"client_composed": True` on individual streamed messages. It requires Python Agent SDK 0.2.158 or later and Claude Code v2.1.248 or later, and the CLI bundled with those SDK versions meets the second requirement.

```python
from claude_agent_sdk import ClaudeAgentOptions

options = ClaudeAgentOptions(verbatim_prompts=True)
```